Five points of cash EBITDA added in 2026 is the financial result that Anthropic's customer story attaches to one company's agents. EBITDA stands for earnings before interest, taxes, depreciation, and amortization. The agents behind the figure work on support tickets, code review, QA, go-to-market motions, and manual finance work, and the company running them with Claude is Canto, the JMI Equity-backed digital asset management vendor.